Tomás built an MCP connector for his company's warehouse inventory system, with tools for checking stock, reserving items and listing shipments. The stock tool is polished, while the other two were written quickly. He wants to know whether anyone at Anthropic might actually try them all.

Someone might. Connectors in Anthropic's directory are scanned automatically and approved as Community connectors by default, but Anthropic may escalate a listing to Verified review. In that review, a reviewer tests each of the connector's tools against the connector pre-submission checklist. Since the test covers every tool, Tomás should bring the reservation and shipment tools up to the checklist's standard too. Escalation is Anthropic's choice, and there is no separate application for the Verified label on a listing.